An IT lead at an engineering firm on the Enterprise plan keeps fielding the same question from staff: which model should they pick for which job? She would like Claude to make that choice for them, both in everyday chats and in the terminal where her developers work.

The model router covers the first half of that wish. It is a beta feature for Enterprise plan organizations that picks a model and effort level for each chat. It works only in the new unified Claude experience, so her developers won't get it in Claude Code, and it isn't in the separate chat and Cowork products either. Before planning a rollout, she should also confirm that her organization is eligible. The router isn't available for some organizations, including those that use zero data retention, a HIPAA-ready configuration, or customer-managed encryption keys.